To guard a prior part's model against being overwritten, the producer of a claude-for-manufacturing geometry estimate rereads that model's version once the run ends and halts if the version has moved. This applies on path B, which adapts a prior part's model to a new drawing. The model and the version it was opened at are stored in a field that stays null elsewhere, even for a path B line that fell back to C2. That field is `base_model_ref`.